Two colleagues at a small agency install Claude Code through npm on the same afternoon and open separate help-desk tickets. The Mac user reports this message:

```text
Error: claude native binary not installed.
```

The Windows user says only that PowerShell can't run the file. The technician can treat both tickets as possibly the same fault.

After an npm install, `claude` is a placeholder script until a postinstall step, run at the end of installation, replaces it with the native binary, Claude Code's real executable. When that replacement hasn't happened, running `claude` on macOS and Linux prints the error above. On Windows, `bin/claude.exe` is that same shell-script placeholder and not a real executable, so PowerShell and CMD report that they can't run it and the message never appears. On both machines, the technician checks whether the binary download or the postinstall step was skipped.